# Prompt review: three email requests for Claude in Chrome

A teammate drafted three requests for Claude in Chrome, the extension that lets Claude act in the Chrome browser, and asked for comments.

**Request 1**

```text
Go through my mail inbox: archive emails from these senders [list], star anything mentioning deadlines, delete obvious spam. Tell me what you archived and what needs my attention.
```

*Comment:* Keep this as written. There is no need to explain where the buttons are or what they do. Claude recognizes buttons, forms, menus and content areas visually, and it understands their purpose; it knows, for instance, that Gmail's "Archive" removes messages from the inbox, just as it knows that a document's "Share" control grants access to others.

**Request 2**

```text
For unread emails tagged "needs response": write replies maintaining my usual tone.
```

*Comment:* Nothing here reserves the sending for you. Add a human review step:

```text
For unread emails tagged "needs response": draft replies maintaining my usual tone. Don't send, just stage them for my review. Note which ones need more context from me.
```

**Request 3**

```text
Copy the subject line of the top email into the search box.
```

*Comment:* Drop this one. A one-time copy-paste is faster to do than to explain, like a single click or a quick edit. The same advice holds for highly subjective decisions that need nuanced judgment and for tasks where doing the work is how you learn a new tool.

**Reuse.** Your account has the classic side panel. After sending the revised second prompt, hover over it and use the icon that appears to save it as a shortcut.